To keep FIFO as the default costing method in TRES Finance while applying LIFO throughout 2024, the tres-cost-basis skill's example sends a default plus one dated period that holds a start timestamp, an end timestamp and a strategy:

```json
{
  "defaultStrategy": "FIFO",
  "strategyPeriods": [
    {
      "startDate": "2024-01-01T00:00:00Z",
      "endDate": "2024-12-31T23:59:59Z",
      "strategy": "LIFO"
    }
  ]
}
```

The two variables have the types `CostBasisStrategy!` and `[CBStrategyPeriodInput]!`. They are passed to the GraphQL mutation `updateCostBasisStrategyByDate`, which answers with the fields `success` and `message`.